**`onCompleteFuture().whenComplete(...)` on an async stream**

`onCompleteFuture()` follows `subscribe()` in a call chain of the Anthropic Java SDK and represents the end of an asynchronous Claude API stream as a future. Attaching `whenComplete((unused, error) -> ...)` lets you inspect the outcome, and a non-null `error` indicates that the stream failed. The chain does the same job as an `AsyncStreamResponse.Handler` with an `onComplete` method.

```java
client.async().messages().createStreaming(params)
    .subscribe(chunk -> IO.println(chunk))
    .onCompleteFuture()
    .whenComplete((unused, error) -> {
        if (error != null) {
            throw new RuntimeException(error);
        }
        IO.println("No more chunks!");
    });
```